**Which content setting governs a chat or a Cowork session**

For a chat in the unified Claude experience, the content in OpenTelemetry monitoring events depends on the **Content capture** checkboxes in **Organization settings > Data and privacy**, and a device policy has no say. A Cowork session running on a user's device obeys the policy deployed there, and a cloud session started from Claude Desktop on the same device can obey it as well. That device policy, used by Team and Enterprise organizations, is the `otlpContentCapture` key.